`kubectl -n cma-server logs job/$server-environment-<environment-name>` prints the log of the Job that checks an environment's key against the database after self-hosted Claude Managed Agents servers start on Kubernetes. Following a database restore, that Job fails for a key created after the backup, so `helm upgrade` fails although the servers are ready. Rerun the server's `helm upgrade`, and while it waits, read the log in a second terminal. Take the environment name from `environments` in your server values file.

```bash
server=$(kubectl -n cma-server get deployment -l anthropic.com/role=server -o jsonpath='{.items[*].metadata.name}')
kubectl -n cma-server logs job/$server-environment-<environment-name>
```